**MCP log levels `debug`, `info`, `notice` and `warning`**

The four least severe log levels in Model Context Protocol (MCP) Logging each have a distinct meaning. `debug` carries detailed debugging information, such as function entry and exit points. `info` carries general informational messages, for example progress updates on an operation. `notice` marks events that are normal but significant, like a configuration change. `warning` signals warning conditions, such as the use of a deprecated feature. MCP Logging itself is deprecated as of protocol version `2026-07-28`.